An agent that should keep its shell and file tools but lose URL fetching and web searching needs just two per-tool entries. With Claude Managed Agents (beta), you include the built-in toolset, name `web_fetch` and `web_search` in `configs`, and give each one an `enabled` value of `false`. Any other built-in tool is removed in the same manner.

```json
{
  "type": "agent_toolset_20260401",
  "configs": [
    { "name": "web_fetch", "enabled": false },
    { "name": "web_search", "enabled": false }
  ]
}
```